Bedtime stories are hard to score with code, so the makers of a story app on the Claude API have a second model rate each one. Their results table has a single cost column holding everything spent on a row. The two prompts under comparison look closer in price than the team expected.

The second model is an LLM judge, and its spend has been folded into each variant's cost. In an eval, that can hide or dampen the cost difference between variants, because the judging expense is mixed with what the story itself cost.

The fix is to record the judge separately on each row. `judge_model` holds the model that did the grading, and `judge_usage` holds the tokens it consumed. The variant's own cost then comes only from the story request's `usage` block, priced at the rates of the model that wrote the story.